**Is there a Claude plugin that checks content the way Google's search quality raters do?**

There is one called Search Quality Rater. It is listed in the Claude plugin marketplace on claude.com, it is made by Devkind, and its listing carries the "Anthropic verified" mark. The plugin evaluates content against Google's Search Quality Rater Guidelines, so the standard it applies is Google's guidelines, while the plugin itself is Devkind's work. According to the marketplace listing, Search Quality Rater covers E-E-A-T, Page Quality, and Needs Met ratings, and it gives structured scoring with cited rationale.